The `/legal-clinic:draft` skill in Anthropic's claude-for-legal repository classes filing a document with a court or agency as a consequential action. Its gate is the supervision workflow written under `## Supervision style` in `~/.claude/plugins/config/claude-for-legal/legal-clinic/CLAUDE.md`. The Part 0 role check reinforces that gate by confirming that a licensed supervising attorney owns the clinic setup. Whichever supervision style the clinic chose, court filings always route through supervision before they are filed.